**Stopping plugin sync into Claude Code only**

An administrator of a Claude Team or Enterprise organization may want members to keep their plugins in claude.ai and Cowork while synced plugins stop reaching the Claude Code command line and Claude Desktop's Code tab. Turning plugins and skills off under Policy in Organization settings goes too far, because it disables plugins in claude.ai and Cowork as well. The targeted control is a Claude Code managed setting, `syncClaudeAiPlugins`, given the value `false`:

```json
{ "syncClaudeAiPlugins": false }
```